After months of chat, a wedding-planning assistant on Claude Haiku 5.5 carries far too much history. Its developer wants to shorten conversations in his own Python code without triggering reasoning mismatches on the Claude API.

Haiku 5.5 has preserved thinking, meaning each replayed `thinking` block must match the messages that came before it. Server-side compaction or context editing is preferred, but on the client the recommended shape is simple compaction: condense the conversation into one message, then begin the next request with that summary and the new user turn.

```python
messages = [
    {"role": "user", "content": summary},
    {"role": "user", "content": new_turn},
]
```

No earlier turns and no earlier thinking are replayed. Since the summary is a plain user message, the request holds no thinking that could fail the check. The compaction must not fall in the middle of a tool round.